A design-review app for mobile teams gives Claude a custom tool called `screenshot` that captures a phone emulator. After the team lets Claude browse staging websites too, requests for a picture of a webpage come back showing the phone.

The collision comes from the browser use tool (`browser_toolset_20260801` in the Claude Messages API), a client toolset whose member tools include one named `screenshot`. A custom tool in the same request may share a member's name, so `name` alone doesn't identify the handler. Browser calls carry `"toolset_name": "browser"`, and the dispatcher should decide on the pair of `toolset_name` and `name`. In Python, where both capture functions are the app's own:

```python
def capture_for(block):
    if block.toolset_name == "browser" and block.name == "screenshot":
        return capture_browser_viewport()
    if block.toolset_name != "browser" and block.name == "screenshot":
        return capture_phone_emulator()
    raise ValueError(f"Unknown or unimplemented member: {block.name}")
```